**Which Plugins API calls can go on my "always okay to resend" list after a server error?**

In the Claude Enterprise Plugins API, the answer depends on the request, and it is the same whether the call ended in a `500` (internal error), a `503`, or a response that never arrived. These requests are safe to repeat:

- Any read
- Validating a marketplace
- Changing the served version, meaning the version members receive
- Setting an installation setting, which controls who can use a plugin
- Setting a marketplace default

Uploads do not belong on the list, because the first attempt might have been stored. Deletions and installation-setting removals need their own handling: a repeat returns `404` if the first request succeeded.